**Which PowerShell setting do I change so that `claude` stops failing with `running scripts is disabled on this system`? I installed Claude Code with npm on Windows.**

Change the execution policy, the PowerShell setting that is blocking the `.ps1` launchers npm created, namely `npm.ps1` and `claude.ps1`. This command allows locally created scripts, and its scope is your own user:

```powershell
Set-ExecutionPolicy -ExecutionPolicy RemoteSigned -Scope CurrentUser
```

After running it, retry whatever failed, whether that was the npm install of Claude Code or launching `claude`. It's one of several fixes: if you'd prefer to leave the policy alone, the `npm.cmd` and `claude.cmd` launchers and Claude Code's PowerShell installer also get you past the error.